**public_thesis**

`public_thesis` is a field of `project.json`, the configuration file written in the scoping step of Anthropic's Clinical Trial Forecast skill. It restates the person's request (the trial, what is being forecast, and any guidance on where to look) for the web-enabled researchers, who never see `question.md` or the supplied background. It must omit whatever the background marks as confidential. The `forecast_scope.md` prompt applies the same rule to every field except `notes`, because all of those fields reach the steps that search the web.